The 3-statement-model skill in Anthropic's anthropics/financial-services repository assigns three blue fills in its default palette, which applies unless the template or user specifies otherwise. Section headers, the titles of the Income Statement, Balance Sheet and Cash Flow Statement, take dark blue `#1F4E79` with white bold font. Column headers such as FY2024A or FY2025E take light blue `#D9E1F2` with black bold font. Check rows and key totals take medium blue `#BDD7EE` with black bold font.